**`claude_code_security_scan_project_updated` (Compliance API activity)**

`claude_code_security_scan_project_updated` is the Compliance API activity type for changes to a Claude Code Security scan project, returned by `GET /v1/compliance/activities`. It is recorded when a project was archived, unarchived, created, or migrated to a new product experience. It also covers four things a user can do: pause the project's scheduled scanning, unpause that scanning, lift a billing pause on the project, and change the project's settings.